# Decision guide: Claude Console or Claude Enterprise for running Claude Code

Claude Code works through either Claude Console (API) or Claude Enterprise. Four questions separate the two.

**Who should own governance?** Console is a fast start for developers, and each machine governs itself. Choose Claude Enterprise when security, IT and finance want access centralized through the existing identity provider, policies for tools, files and MCP servers enforced on every client by server-managed settings, and cascading spend caps.

**How will policy reach developers?** Console has no native UI for Claude Code policy. Settings have to be pushed to machines by mobile device management (MDM) such as Jamf or Intune, or by config management such as Ansible or Puppet. Claude Enterprise provides a native UI for `managed-settings.json` allow/deny rules, which decide the tools that Claude Code can use. That UI covers rules that block bash commands, such as `Bash(curl:*)` and `Bash(sudo:*)`, and rules that keep Claude Code out of sensitive files, such as `Read(.env)` and `Read(./secrets/**)`.

**Are audit logs wanted?** Console has no audit log support, though Claude Code does support OpenTelemetry. Claude Enterprise has audit logs plus the Compliance API, which carries audit log events. On Enterprise plans the Compliance API also makes transcripts of local CLI and Desktop sessions available.

**What shape should spend limits take?** Console offers organization limits, workspace limits, and per-developer limits in Claude Code workspaces. Claude Enterprise arranges limits as Organization, then Group, then Individual, integrated with role-based access control (RBAC) groups. The Primary Owner or an Owner sets them, and no user can exceed the organization limits.